**New to the Claude Agent SDK in Python. What should the function under `@tool` look like, and what does it return?**

A `@tool` handler is an async function. It receives a single `args` dict instead of separate parameters, and it returns a dict of the form `{"content": [{"type": "text", "text": ...}]}`. Here is an expense policy lookup:

```python
import json
from claude_agent_sdk import tool

@tool(
    "check_policy",
    "Look up the expense policy for a category. Returns the approval limit.",
    {"category": str, "amount": float},
)
async def check_policy_claude(args):
    limits = {"meals": 75.0, "travel": 500.0, "software": 200.0, "other": 50.0}
    category, amount = args["category"], args["amount"]
    result = {
        "category": category,
        "limit": limits.get(category.lower(), 50.0),
        "requires_receipt": amount > 25.0,
    }
    return {"content": [{"type": "text", "text": json.dumps(result)}]}
```

The inputs are read as `args["category"]` and `args["amount"]`, and the result dict is serialized with `json.dumps` into the text block.